Owen's furniture assistant has two folders available, one with a shopper's tastes and one with the brand's product guidance, and he wants to tell the agent what each is for. In Claude Managed Agents these folders are memory stores, persistent files attached to a session through its `resources` list, and each entry in that list can carry its own `instructions` string. For the shared catalog, Owen's Python SDK entry reads:

```python
{
    "type": "memory_store",
    "memory_store_id": catalog.id,
    "access": "read_only",
    "instructions": "Brand-wide product guidance. Consult before recommending items.",
}
```

`catalog` is the store holding that guidance. The shopper's read-write entry gets a different string, such as `"This customer's personal preferences."`, so each store comes with its own explanation of purpose. Memory stores are part of the Claude Managed Agents public beta, and the API may change before general availability.